Pipelines, migration, preflight, agent runtime, CLI, and API are the six topics addressed by one set of official skills for AI coding agents such as Claude Code and Cursor. Someone looking for agent skills on any of those Buildkite subjects will find them together in a single Claude marketplace plugin, which is named Buildkite and listed at claude.com/marketplace/plugins/buildkite.